# Lint rules for a repository that calls Claude Managed Agents

These rules flag mistakes that can be found by static matching in Python, TypeScript and Go code written for the Managed Agents beta.

**MA001: two beta values on a memory store request (all languages).** Flag any memory store request whose `anthropic-beta` content includes both `managed-agents-2026-04-01` and `agent-memory-2026-07-22`. The API answers that combination with a 400. Only the second value belongs there, and the SDK already supplies it on `client.beta.memory_stores.*` calls.

**MA002: Python spelling of deployment runs in TypeScript.** The two languages share method names under `client.beta.*`, which invites copying. This read-only resource, with `list` and `retrieve`, is spelled differently in each.

```typescript
client.beta.deployment_runs.list // flagged
client.beta.deploymentRuns.list  // accepted
```

**MA003: sending through a thread (Python, TypeScript).** Thread events can only be listed and streamed. Sending happens at session level.

```python
client.beta.sessions.threads.events.send  # flagged
client.beta.sessions.events.send          # accepted
```

The same rule flags `create`, `update` and `delete` on `sessions.threads`, none of which exists.

**MA004: validation called on the vault (Python).** The MCP OAuth validation method is part of credentials.

```python
client.beta.vaults.mcp_oauth_validate              # flagged
client.beta.vaults.credentials.mcp_oauth_validate  # accepted
```

In Go the accepted path is `client.Beta.Vaults.Credentials.McpOauthValidate`.

**MA005: literal capitalization in Go.** Go uses `client.Beta.*` and capitalized names, but three verbs change outright: `create` is `New`, `retrieve` is `Get`, and `stream` is `StreamEvents`.

```go
client.Beta.Sessions.Events.Stream       // flagged
client.Beta.Sessions.Events.StreamEvents // accepted
```